Subscription linking on Microsoft Azure is how an Anthropic program that your organization is approved for comes to apply in Claude in Microsoft Foundry. The linked Azure subscription, one type of linked cloud account, is a subscription that you have proved you administer, and it covers no platform other than Claude in Microsoft Foundry. One case is handled differently. When your own customers use Claude through your product on Claude in Microsoft Foundry, you leave the subscription unlinked, and your Anthropic account team links your Foundry organization instead.